**Worked example: the backend of a chat app on Claude Platform on AWS**

Suppose a backend relays user messages into existing Claude Managed Agents sessions, streams the activity back to a browser, and lets users edit what is kept in a memory store. Mapping each call to its IAM action gives the route permissions it needs.

*Step 1: sending.* A message goes in through `POST /v1/sessions/{id}/events`, which `UpdateSession` authorizes. That same action covers `POST /v1/sessions/{id}/resources`, `POST` and `DELETE` on `/v1/sessions/{id}/resources/{id}`, and `POST /v1/sessions/{id}/threads/{id}/archive`. The backend can therefore remove a resource or archive a thread without holding `DeleteSession` or `ArchiveSession`.

*Step 2: watching.* Live output comes from `GET /v1/sessions/{id}/events/stream` and history from `GET /v1/sessions/{id}/events`. Both need `GetSession`, as do the reads of `/resources`, `/resources/{id}`, `/threads`, `/threads/{id}`, `/threads/{id}/events` and `/threads/{id}/stream` beneath a session.

*Step 3: editing memories.* Showing entries under `/v1/memory_stores/{id}/memories` or `/v1/memory_stores/{id}/memory_versions`, as a list or one at a time, takes `GetMemoryStore`. Adding, changing or deleting a memory takes `UpdateMemoryStore`, which also permits `POST /v1/memory_stores/{id}/memory_versions/{id}/redact`.

Four actions cover these routes:

```text
aws-external-anthropic:GetSession
aws-external-anthropic:UpdateSession
aws-external-anthropic:GetMemoryStore
aws-external-anthropic:UpdateMemoryStore
```

CloudTrail logs every call above as a Data event.

*Step 4: checking the remainder.* Any further public Claude API route the backend calls should be looked up in the platform's route-to-action mapping. A route that is missing from it is unavailable on Claude Platform on AWS, and the gateway denies the request.